Mei designs the interface of a desktop application for sound engineers. The application is a Model Context Protocol (MCP) client, and some existing servers it connects to send diagnostic messages during requests. She has sketched a side panel, a status line and a hidden console, and wonders which one the protocol requires.

None of them is required. These messages belong to MCP Logging, which lets servers send structured log messages to clients, and protocol version `2026-07-28` does not mandate any user interaction model for it. Implementations are free to expose logging through whatever interface pattern suits their needs, so Mei can pick the layout that works for engineers at a mixing desk.

One caution affects how much effort she invests. Logging is deprecated as of `2026-07-28`: new implementations SHOULD NOT adopt it, and existing ones SHOULD migrate to `stderr` for stdio transports or to OpenTelemetry.